Handling a website's privacy compliance by asking Claude is the purpose of one plugin in the Claude marketplace. It addresses two laws by name in its tagline, the General Data Protection Regulation (GDPR) and the California Consumer Privacy Act (CCPA), and covers cookie consent, terms and conditions, and a cookie scanner that finds trackers on a live site. That plugin comes under the full title "iubenda: Privacy policy & cookie banner".